**`workflow_run_id` and measuring one run's usage**

On a session thread in Claude Managed Agents (beta), `workflow_run_id` identifies the workflow run that the thread belongs to. A workflow run is one execution of an agent-written program that runs many agents in threads. To measure a run's usage, list the session's threads, keep those with the run's `workflow_run_id`, and sum the token counts in their `usage`. Skip any thread that has no `usage`. Page through the list by passing each response's `next_page` as `page` until `next_page` is `null` or missing. Archived threads, whose status is `terminated`, appear in the list, so a finished run is still counted.